**Q: I've declared a memory store with the Anthropic Terraform provider and want to put a document in it. I assume I can point at the store's `id` in HCL rather than pasting the ID by hand. Is that right?**

Yes. The documented example for `anthropic_beta_bedrock_memory`, the resource for a text document at a path inside a memory store, links the memory to its store by reference:

```terraform
resource "anthropic_beta_bedrock_memory" "example_beta_bedrock_memory" {
  memory_store_id = anthropic_beta_bedrock_memory_store.example_beta_bedrock_memory_store.id
  content         = "Prefers short answers, with dates in ISO 8601 format."
  path            = "/preferences/formatting.md"
}
```

Here `memory_store_id` takes the `id` of an `anthropic_beta_bedrock_memory_store` resource named `example_beta_bedrock_memory_store`. The `content` and `path` values are samples to swap for your own. Those three arguments are the only required ones.